# Annotated Config: A Datasheet Q&A Agent with Workflows Disabled

This Python SDK definition for Claude Managed Agents (beta) describes an agent that answers one engineering question at a time. Some questions require reading many public datasheets.

```python
agent = client.beta.agents.create(
    name="Datasheet assistant",
    model={"id": "claude-opus-5-6", "effort": chosen_effort},  # (1)
    system="You answer one component question at a time. When a question needs many datasheets read, delegate the reading to copies of yourself, then work out the answer yourself. Check your work before replying.",  # (2)
    tools=[{"type": "agent_toolset_20260401",
            "default_config": {"permission_policy": {"type": "auto"}},
            "configs": [{"name": n, "enabled": True} for n in ("web_fetch", "web_search")]}],
    multiagent={"type": "multiagent_20261001",
                "subagents": {"type": "enabled", "predefined_agents": [{"type": "self"}]},  # (3)
                "workflows": {"type": "disabled"}},  # (4)
)
```

1. Effort sits beside the model ID. `chosen_effort` holds a level above the model's default, a recommended way to improve Q&A accuracy. If the agent moves to Claude Fable 5.2 or Claude Mythos 5.2, a level above `high` needs a measured gain to justify it.
2. The prompt contains no sentence about starting a workflow run, which matches note 4.
3. The roster, meaning the agents available for delegation, holds only `{"type": "self"}`. Copies read in parallel threads in the same container, each with a fresh context window. Only their reports come back, so the delegating agent (the coordinator) keeps a small context.
4. Dynamic workflows are off because a single agent is handing one question's reading to itself. They would stay on only for a question that spans hundreds of documents.

This exception does not extend to teams. If the user asks for helpers or specialists, for example a power expert and a packaging expert, that is a team and it keeps workflows on, even when it processes one item at a time.